**Estimating a migration: what changes on the wire?**

*I need to size a move from the Claude API to Claude Models on Google Cloud (Anthropic managed). Do I budget time for rewriting payloads, response parsing and model names?*

Budget nothing for those three. Request bodies, streaming and responses on Claude Models on Google Cloud (Anthropic managed) are the Claude API's own, and so are the `anthropic-version` and `anthropic-beta` headers. Model IDs carry over unchanged too: `claude-opus-5-6` and `claude-sonnet-5-6` are written exactly that way, with no prefix and no `@` date separator.

The URL is the part that differs, and authentication uses Google credentials. In SDK code, the Google Cloud client builds the endpoint for you, so never write it by hand. Leave some time to check feature availability, since the platform has per-feature limits.